**Problem set with solutions: prompt cache arithmetic on Claude models**

Prices are per million tokens. A cache write stores prompt content, and a cache read reuses it.

**Problem 1.** A tutoring app repeats a 350-token instruction on every Claude Sonnet 5.5 call. Can that prompt be cached?

*Solution.* It cannot, because the minimum cacheable prompt length on Claude Sonnet 5.5 is 512 tokens.

**Problem 2.** Price a 40,000-token style guide on Claude Sonnet 5.5 four ways.

*Solution.* As ordinary input at $2, it costs $0.08. A 5-minute cache write at $2.50 costs $0.10, and a 1-hour write at $4 costs $0.16. Each cache read at $0.10 costs $0.004.

**Problem 3.** A colleague computes 10% of $2 and expects reads at $0.20. Find the error.

*Solution.* The 10% figure is the general rate, and several models differ from it. Claude Sonnet 5.5 charges 5% of base input, as do Claude Sonnet 5.6, Claude Opus 5.5 and Claude Opus 5.6. A 2.5% rate covers Claude Fable 5.1, Claude Fable 5.2, Claude Mythos 5.1 and Claude Mythos 5.2.

**Problem 4.** Base input / output prices are $8 / $40 for Claude Fable 5.2, $4 / $20 for Claude Opus 5.6, $2 / $10 for both Claude Sonnet 5.6 and Claude Sonnet 5.5, and from $0.10 / $0.50 for Claude Haiku 5.5. Compare cache reads on the first four.

*Solution.* Claude Fable 5.2 gives 2.5% of $8, and Claude Opus 5.6 gives 5% of $4, so both read at $0.20. The two Sonnet models read at $0.10.